Which fields to record, how to use percentiles, and how to set a changed version of a Claude application against the current one are questions that arrive as soon as a latency change is about to be timed. Latency varies with traffic load and time of day, so the claude-api skill's `latency-optimize` workflow compares within a single run. The reference that handles these timing questions, along with the request-timing script called the probe, is `shared/latency-optimization/measuring.md`.